# How to connect directory sync in Claude for Government

Directory sync, which also goes by the name SCIM provisioning, imports users and groups from your agency's identity provider into Claude for Government. It is optional. Once the groups have arrived, administrators route them to organizations and map them to seat tiers and roles. A tenant is your agency's deployment and holds the organizations, so the connection is made by a tenant administrator in the tenant view of the web portal.

1. Open the portal in a browser at your agency's Claude for Government address followed by `/gateway`, sign in, and select **Switch to tenant view** in the footer.
2. Go to **Identity and access** and open **SCIM provisioning**.
3. Copy the SCIM base URL, then select **Generate token**.
4. Copy the token before you select **Done**. The portal displays it a single time.
5. In your identity provider's provisioning settings, paste the base URL and the token.
6. Still in the provider, pick the users and groups that should sync, and turn provisioning on.
7. After the first sync, check **Directory groups** in the portal, where your groups now appear. People who were synced but are not yet linked to an account wait in a list on that same page.
8. Under **Provisioning rules**, route each group to an organization.

Order matters in the last step, because the first rule that matches a person decides the outcome. Suppose one group holds the research staff and a wider group holds the whole agency, research staff included. Add the rule for the research group first, so that its members reach Research Office before the wider rule can claim them.